# Review: a Windows shortcut sheet for the Claude Desktop Code tab

A teammate converted the macOS shortcuts for the **Code** tab in Claude Desktop into a Windows sheet and asked for review.

```
New session                       Ctrl+N
Close session                     Ctrl+W
Take session out of split view    Ctrl+W
Switch between sessions           Alt+Tab
Next / previous session           Ctrl+Shift+] / Ctrl+Shift+[
Toggle diff pane                  Ctrl+Shift+D
Toggle Browser pane               Ctrl+Shift+B
Select element in Browser         Ctrl+Shift+S
Toggle terminal pane              Alt+`
Close focused pane                Ctrl+\
Open side chat                    Ctrl+;
```

**Split view line: wrong.** The Mac shortcut is Cmd+Ctrl+W. On Windows and Linux the pair Cmd+Ctrl turns into Ctrl+Alt, so the line should read Ctrl+Alt+W. As written, it repeats the close-session shortcut.

**Switching line: wrong.** On macOS this is Ctrl+Tab and Ctrl+Shift+Tab. Shortcuts starting with Ctrl don't change between platforms, so copy them as they are.

**Terminal line: wrong for the same reason.** Ctrl+\` toggles the terminal pane everywhere. Alt replaces the Mac combination Cmd+Option, which this shortcut doesn't contain.

**Remaining lines: correct.** Each swaps a plain Cmd for Ctrl. The macOS originals are Cmd+N (new session), Cmd+W (close session), Cmd+Shift+] and Cmd+Shift+[ (next and previous session), Cmd+Shift+D (diff), Cmd+Shift+B (Browser), Cmd+Shift+S (element selection), Cmd+\ (close the focused pane) and Cmd+; (side chat).

Once those three lines are fixed, the sheet also serves Linux users of the beta app, since the same substitutions apply.